# Reference card: beta headers for cache-preserving changes on the Claude API

Prompt caching on the Claude API is a prefix match, so editing a top-level request field usually invalidates whatever was cached after it. Four common changes have an alternative that places the change inside `messages[]`, after the cached prefix. The alternatives are gated separately, each with its own header and model list.

| Change | Form inside `messages[]` | Beta header |
|---|---|---|
| New system instructions | `{"role": "system", "content": "..."}` message | None |
| Add or remove a tool | `tool_addition` / `tool_removal` blocks | `mid-conversation-tool-changes-2026-07-01` or `inline-tools-2026-09-15` |
| One-turn reminder | System message with `clear_at: "next_user_message"`, left in the transcript | `mid-conversation-system-clear-at-2026-08-21` |
| Different `effort` | `{"role": "system", "content": [], "output_config": {"effort": ...}}` message | `mid-conversation-output-config-2026-07-01` |

**System messages and `clear_at` reminders** share one model list: Claude Opus 5, Opus 5.6, Opus 5.5, Opus 4.8, Fable 5, Fable 5.1, Fable 5.2, Mythos 5, Mythos 5.1, Mythos 5.2, Sonnet 5.6, Sonnet 5.5 and Haiku 5.5. The `clear_at` form replaces the habit of injecting a reminder and deleting it on the next request, which invalidates the cache.

**Tool blocks** run on those same thirteen models, and Claude Sonnet 5 is excluded. Either of the two headers enables them, and they take the place of editing the top-level tool definitions.

**The effort message** has a shorter list: Claude Fable 5.2, Mythos 5.2, Fable 5.1, Mythos 5.1, Opus 5.6, Opus 5.5, Opus 5, Sonnet 5.6, Sonnet 5.5 and Haiku 5.5 (thinking on only). Claude Opus 4.8, Fable 5 and Mythos 5 accept mid-conversation system messages but do not appear on this list.